`unavailable` can appear as the `cache_miss_reason` type when cache diagnostics examines a very long Claude Messages API conversation. The feature normally names the first place where a request diverged from the previous one, but it has a comparison horizon. If the only change sits deep in the message list, the response might say `unavailable` and give no precise location. The request is still processed normally. Other conditions, such as a changed `tool_choice` or `thinking` parameter, can yield the same type.